`inferenceFoundryApiKey` is the managed-configuration key that holds a Microsoft Foundry resource's API key in Claude Desktop on 3P. An administrator who chooses the API-key approach places the resource's key in this setting, and no per-device preparation is required. The key is a long-lived secret that users share and that travels in the managed profile, so it gives no per-user identity. It is the simplest way to start and suits a proof of concept or a single team.